`case_id` is the path parameter of Respond to Review Case, a beta endpoint of the Claude API at `POST /v1/compliance/review/cases/{case_id}/respond`. It is a string that holds the ID of the compliance review case being answered, and that ID has the form `rvc_...`. A compliance review case is a record of an organization's messages that Anthropic flagged and sent to the organization to review. The case named by `case_id` is the one that the response closes.